**Turning Research into Presentations with Claude.ai**

Claude Academy's use case "Turn research into presentations" belongs to the Education category, runs in Claude.ai and takes about 15 minutes. It starts from a research paper and any supporting data and ends with two materials: a slide outline and speaker notes. Together they show what is compelling in the findings, how to structure the story and which visuals would help. The result is a framework from which the presenter builds the talk. The researcher supplies subject expertise, and Claude extracts themes, restructures content and handles formatting details.

The work begins with a description of the presentation context, meaning facts such as the time limit, the audience and the number of presenters. With those stated, the user asks Claude to extract the key findings and create structured presentation materials from the paper and its data.

Slides come through a connector, a link between Claude and another tool. Once the Canva connector is connected, Claude can generate complete slide decks that the user opens and edits directly in Canva, adjusting the design, emphasizing key points and adding a personal visual style.

The example response in the use case shows both deliverables. One is a Canva presentation organized around themes and patterns that emerged from the data, offered as three design options from which the user picks a preferred one. The other is a speaking script in DOCX format that distributes content logically across the presenters, so that each speaker's insights become the foundation for the next speaker's. Presenters open the script in Word to personalize the language, add their own examples and practice their delivery style.